A public repository may still be taken for a private one in Claude Code's auto mode, because the classifier that reviews tool calls presumes private visibility when it lacks evidence to the contrary. The remote host and the repository name are examples of evidence it can use. Two direct ways exist to tell it that the repository is public: write that in your message, or record it under Repository visibility in `autoMode.environment`.